**API key and Console users moving from the terminal to Claude Desktop**

For anyone who authenticates Claude Code with an API key or a Claude Console account, two version numbers matter: v2.1.347, the normal minimum, and v2.1.339, which is enough if feature-flag fetching is turned on. Routing either sign-in through an LLM gateway removes the option. Sessions on a third-party provider and Claude apps gateway sessions never have it. The option in question is `/desktop`, the Claude Code command that takes terminal work into the Claude Desktop app.